Yesterday Ines, a technical writer, had Claude restructure a set of help articles in the background. Today she wants one more change, but the job's icon has shrunk to a small dot. She assumes it's gone and begins retyping the whole brief for a new job.

The retyping isn't needed. In Claude Code's agent view, the research preview screen opened with `claude agents`, the `∙` shape means the session's process has exited, but its conversation is saved.

Ines can still select the row and press `Space` to peek at its most recent output. When she sends a reply, or presses `Enter` on the row, Claude restarts the session from its saved conversation. Typing into the main input at the bottom would instead start a separate new session.